**Questions and answers: the offline Linux package of Claude Desktop on 3P**

*Does the offline `.deb` of Claude Desktop on third-party (3P) carry everything that the app needs?*
No. It holds Claude Desktop, the Claude CLI binary, and the VM workspace bundle. System packages come through `apt` from the mirror that your devices already use. That mirror needs the QEMU and UEFI firmware packages for tasks, `openssh-client` for SSH remote sessions, `bubblewrap` and `socat` for the sandbox in Code sessions, and `gnome-keyring` for saved sign-ins and keys on devices without KDE Plasma.

*What happens if the sandbox packages never arrive?*
Code sessions then run commands outside the sandbox. Look for `/usr/bin/bwrap` and `/usr/bin/socat`, and install `bubblewrap` and `socat` if either file is missing.

*Both files exist. Can the sandbox still be blocked?*
It can on Ubuntu 24.04 or later, where AppArmor may block it. Shell commands in Code sessions then either fail or run unsandboxed.

*When should the configuration reach the devices?*
Deliver it before you install the package. To keep the app from contacting Anthropic, include the keys that turn off connections to Anthropic in that configuration.

*Can I export a file from the in-app configuration window and add those keys by hand?*
Set them in the window before you export. The app can ignore the settings in an exported file once you edit it.

*Can I put only those keys in `/etc/claude-desktop/managed-settings.json`?*
Don't do that. With those keys alone in the file, the app disregards the user's local configuration, inference provider included, and tries to load claude.ai.